After an agent finishes its work in a session, the transcript remains in storage, and it goes away when the developer deletes it. That behavior follows from sessions being stateful resources. The product that works this way is Claude Managed Agents, currently in beta. It does not qualify for zero data retention (ZDR) unless it is self-hosted under Legacy ZDR, the sole exception to its ZDR status.